Someone connecting an AI agent to the Rootly incident management platform has a choice of two authentication methods: signing in through OAuth2 login, or using an API token. Both options are named on the Claude marketplace page for the Rootly connector. They are the methods supported by the Rootly MCP server, which gives clients such as Claude and Cursor access to Rootly.